**Does the most restrictive role apply on the Security posture page?**

*In other tools I've administered, the strictest permission prevails. A teammate in claude.ai has the Custom role type and gets Can view from one custom role and Can manage from another. Is she read-only on the Security posture page?*

She isn't. When a member fits several tiers of access to the claude.ai Security posture page, the tiers are checked in a fixed order and the first match applies:

1. **Owner**, **Primary owner**, or a custom role with **Owner access**
2. **Can manage**
3. **Can view**

Your teammate matches **Can manage** before **Can view**, so she can see the page, attest, and clear attestations. She can't turn the page off and on, since that belongs to the first tier only.